**Q: How often does the Claude for M365 add-in fetch collector settings from the admin console? Any retry?**

In a Claude Enterprise organization, the add-in for Excel, PowerPoint, Word, or Outlook reads the OpenTelemetry collector settings (`otlp_endpoint`, `otlp_protocol`, `otlp_headers`) from the Claude admin console at two moments: when it loads and when a user signs in. It waits up to 15 seconds for the answer. If a read fails, it tries up to three more times over the next two minutes.

Only a collector set in the Claude admin console is read this way. Traces and diagnostic logs sent before an answer arrives go to Anthropic's collector through the allowlist filter, not to yours.